**I'm writing a typed parser for `platform_google_managed_project_data_controls_updated` from the Claude Compliance API. What shape do the `updates` items take, and can the before/after values be missing?**

This activity from `GET /v1/compliance/activities` records updates to a Google Cloud project's Google-managed data controls, and every `updates` item has four possible fields. `type` names the setting that changed and is `"cmek_external_key_id"`, `"storage_bucket"` or `"unspecified"`. `region` is the code of the region the setting applies to, such as `us`. `previous_value` is the setting just before the change, and `current_value` is the setting just after it. Both are optional strings that may be null: `previous_value` is absent if the region had no value, and `current_value` is absent if it has none afterward.